A short, abstract prompt like `"Create a chart"` or `"Format this data"` is a bad test of whether a skill's description gets the skill invoked. A good one reads like a real message from someone using Claude Code or Claude.ai, carrying some backstory, job context, a file path, column names and values, a company name or a URL. Typos, abbreviations, lowercase text and casual speech are allowed, the set should mix short and long prompts, and it should lean toward edge cases. This is the guidance for trigger eval queries in skill-creator, a skill in Anthropic's claude-plugins-official repository on GitHub.